**When I type a coworker's name to find them in Claude Enterprise, is that text covered by our customer-managed key? Would switching from the app to the browser change anything?**

It might not be covered, and switching won't help. Search boxes that look up members, projects, or artifacts by name send the typed text in the request URL, and they do so on the web and in the apps alike.

Because the text travels in the URL, it might be recorded in logs outside your customer-managed encryption key (CMEK). The same holds whether you type a colleague's name, a project name such as "Q3 planning", or the name of an artifact.